**Reference table: matching a legal team's complaint to a Claude capability**

Lawyers rarely ask for a large language model (LLM) by name. They describe a frustration, and a developer has to recognize whether it is one of the indicators that an LLM such as Claude should handle the summarization. The table translates four common complaints.

| What the team says | What Claude can do | Where it pays off |
| --- | --- | --- |
| "There are too many files, and reading them all costs too much." | Process and summarize vast amounts of legal documents rapidly, cutting the time and expense of manual review | Due diligence, contract analysis, litigation discovery |
| "We can't find anything in our agreements." | Extract and categorize metadata such as parties, dates, contract terms and specific clauses | Contract management, compliance checks, searchable databases of legal information |
| "Research leaves no time for strategy." | Quickly analyze large volumes of case law, statutes and legal commentary | Finding relevant precedents, extracting key legal principles, summarizing complex arguments |
| "A summary I can't trace is useless." | Include accurate citations for referenced legal points when prompted | Review and verification by legal professionals |

Two rows deserve a comment. In the research row, the purpose of speeding things up is to move the professionals' attention to higher-level analysis and strategy development. In the last row, the complaint reflects a real requirement of legal writing: proper attribution and citation are crucial both for credibility and for compliance with legal standards. Since Claude is prompted to supply those citations, the request belongs in the prompt.

A single project can match more than one row. A team sorting acquired contracts for due diligence, for example, might want both fast bulk review and extracted metadata.